Anthropic's Financial Analysis Solution (FAS) is a foundation that financial institutions can use to build AI agents for financial services. One group of its pre-built integrations covers market intelligence: direct connections to FactSet, S&P Capital IQ and other data sets. Through these connections, an agent can access real-time market data, corporate fundamentals and historical analytics, and the institution does not have to do custom API development to reach them.